Hana's security team issues certificates on request, and she must fill in a ticket for the certificate authority that Claude Code's self-hosted Agent Proxy will use to sign a certificate for each host a session reaches. The team's usual delivery is a passphrase-protected key in a separate file, which won't work here.

This authority is called the interception CA, and the proxy expects it as one PEM file containing both the CA certificate and its private key. Hana's ticket lists these requirements:

- The key is RSA, unencrypted, and at least 2048 bits.
- The certificate is a CA: `basicConstraints=critical,CA:TRUE`.
- It allows certificate signing.
- It carries a subject key identifier.

She then points the required `SELF_HOSTED_AGENT_PROXY_CA_FILE` variable at that file and makes sure the proxy's account can read it.